Guest soloists join a symphony orchestra's Slack for a week at a time. The stage managers want only people answering them, in any channel, while they are around.

Claude Tag, which puts Claude in Slack, has a guest policy: the setting for what Claude does while a Slack guest is present. The Claude Tag API, a beta for Claude Enterprise organizations, can set it on the whole workspace. The value is an object with a `type` field, and `restrict` keeps Claude from answering while a guest is in a channel. In Python:

```python
import anthropic

client = anthropic.Anthropic()

workspace = client.beta.organization.claude_tag.slack_workspaces.update(
    "slws_011CZkZnWa7xPc3uJfZe5LgT",
    settings={"guest_policy": {"type": "restrict"}},
)

print(workspace.settings.guest_policy)
```

The printed field shows the result. The policy reaches every channel that doesn't set its own, and the change can end Claude's running sessions in the channels that inherit it.